**I set `ANTHROPIC_FEDERATION_RULE_ID` and the other federation variables in my GitHub Actions job, figuring they're equivalent to a profile. Why does `terraform apply` fail with the Anthropic provider?**

They aren't equivalent for Terraform. `terraform apply` connects twice, and in some setups the Claude API accepts an identity token only once, which is the default on GitHub Actions. The federation environment variables fail there, since nothing keeps the access token for the second connection. A Workload Identity Federation profile does save the access token, so the second connection can use it.

Replace the variables with a federation profile and select it through `ANTHROPIC_PROFILE`. That is the credential to use in a pipeline with the `anthropics/anthropic` provider, which is in beta, on the Claude API.